**Okay, SSO is working and our policies are set. How many people should try Claude first at our nonprofit, and what do I prepare for them?**

You have reached Activation, the second phase of a Claude for nonprofits rollout, which focuses on first users and early wins. Recruit 3–5 champion team members to give you pilot feedback. On the preparation side, create shared projects and upload Claude documentation. Activation is also when you choose use cases, beginning with a horizontal productivity win before department-specific ones. Champions matter later as well: in the final Expansion phase, trained champions become the peer support network that scales the organization's impact.